While adapting a script that builds company summaries in Word, a developer at a boutique advisory firm sees `size: 36` on the company name and assumes the heading will be enormous.

It comes out at 18pt. The tear-sheet skill in the S&P Global plugin, in Anthropic's anthropics/financial-services GitHub repository, gives sizes in half-points for docx-js, the library its generated Node script uses to build the document. The default font is Arial, and the sizes are:

- Company name: 18pt bold (size 36)
- Section headers: 11pt bold (size 22)
- Body text: 9pt (size 18)
- Table text: 8.5pt (size 17)
- Footer: 7pt italic (size 14)

Individual templates can override these, and the overrides are set in each reference file's Formatting Notes, so the developer should look there too. The page itself is US Letter portrait with 0.75-inch margins, written as 1080 DXA on all sides.